A solo developer building an experience for Spectacles has two problems in one week: he has no artist to make the art he needs, and his project behaves oddly in ways he can't trace.

The Lens Studio AI extension for Claude addresses both, by its listing's account in the Claude marketplace. For the missing art, the listing says the extension can generate 3D models, textures, and face masks with GenAI, meaning generative AI. For the odd behavior, it says the extension can debug and analyze a Lens, the AR effect being built for Snapchat or Spectacles, with AI-powered insights. He works with it through natural language. The extension needs an active session of Lens Studio 5.15 or later, so he launches that application before installing.